Older integrations may still attach a legacy beta header when they have Claude run code in its sandbox. Such headers remain valid opt-ins on the Claude API, but none is necessary for a current version. A tool entry such as this Python SDK example is enough:

```python
tools=[{"type": "code_execution_20250825", "name": "code_execution"}]
```

The same holds for `code_execution_20260120` and `code_execution_20260521`. All three are accepted by every model with code execution support, and none calls for `anthropic-beta`.